# How to use Covered Models in Claude Code and Cowork under the BAA

Covered Models such as Claude Fable 5 need 30-day data retention. On a HIPAA-ready Claude Enterprise plan, the HIPAA configuration lets members use them in Claude Code and Cowork while staying inside Anthropic's Business Associate Agreement (BAA), which the organization must have signed. This avoids creating a separate organization without zero data retention (ZDR).

**Steps**

1. Ask your Anthropic account team to turn on the HIPAA configuration. This comes first.
2. Have the Primary Owner apply the configuration to both Claude Code (local mode) and Cowork (local mode).
3. If Claude Code currently runs with ZDR, treat the HIPAA configuration as its replacement. Covered Models are reachable on this route only without ZDR for Claude Code.

**What is covered afterward**

Claude Code in the terminal, Claude Code in the Code tab of Claude Desktop, and Cowork in Claude Desktop become Eligible Services, meaning configurations that the BAA covers. Anthropic holds requests from both products under standard retention, which is why Covered Models work in them.

**What is not covered**

Cowork in the cloud is outside the BAA, and it is unavailable once the configuration is applied. Until the configuration is in place, Cowork can run Covered Models but is not an Eligible Service, so keep protected health information (PHI) out of it.

**Other ways off ZDR**

An Enterprise organization with ZDR on Claude Code can also ask the account team to change the retention setting or create a separate sandbox organization, or it can use Claude Code through a first-party (1P) API organization with standard retention. All three fall outside the BAA and must never receive PHI.